A developer with read-only files under Perforce may want Claude Code to stop at those files and not write over them unannounced. Claude Code 2.1.98, dated April 9, 2026, offered that behavior as an opt-in: the Edit, Write and NotebookEdit tools failed on a read-only file and returned a `p4 edit` hint. The behavior applied only when this environment variable was set:

```
CLAUDE_CODE_PERFORCE_MODE
```